Skill definitions and the data produced when a Skill executes are retained by Anthropic according to its standard policy, and a zero data retention (ZDR) arrangement does not cover them. This holds whether a developer calls the Skills API or sends Claude a message that uses a Skill. The feature is Agent Skills on Claude Platform, and its not-eligible status for ZDR applies to these endpoints:

- `/v1/skills`
- `/v1/messages` with `skills`